**Q: Longest pause the Claude beta browser toolset allows in a single step?**

Thirty seconds. The `wait` action in the browser toolset of the Claude beta Messages API pauses for a given `duration`, a number expressed in seconds with a minimum of 0 and a maximum of 30. Its input type, `BetaBrowserWaitInput`, also accepts an optional `tab_id`, the tab to act on, which defaults to the active tab when omitted. A `wait` input at the upper limit looks like this:

```json
{ "duration": 30 }
```